**`docker compose down -t 0` for a compromised MCP tunnel**

`docker compose down -t 0` stops a compromised Claude Enterprise MCP tunnel stack that runs on Docker Compose. Run it in the install's deployment directory as soon as an Owner has archived the tunnel, and not earlier. It cuts open calls.

```bash
docker compose down -t 0
```

Stop each other project from the deployment directory with `docker compose -p <name> down -t 0`.